Even with the beta header `anthropic-beta: webhooks-2026-10-07` in place, an organization can receive `404` from `GET /v1/organizations/webhooks/{webhook_endpoint_id}` on the Claude API. This happens while the feature is not yet on for that organization. Access is granted one organization at a time, and Anthropic is the party that switches it on. The beta feature in question is organization webhook endpoints, meaning webhook endpoints that belong to the organization and not to a workspace.